**Q: I'm picking up on-call midweek. To catch up on the On-Call Kit's `lessons.md`, I scroll to the bottom for the latest entries, right?**

No, start at the top. The `lessons.md` incident log in Anthropic's On-Call Kit (anthropics/oncall-kit) lists entries newest first, below a one-line banner that begins with `Status:` and is kept current. The banner is the resume point: any person or session picking up the file reads the first five lines and knows where things stand. The template has Claude update the banner whenever it appends an entry. Its sample wording shows the intended content:

```
Status: {{one line, kept current — e.g. "quiet week; watching the
runner-image pin from INC-example; next: promote #merge-queue (3
recurrences)"}}
```